`--color` and `--no-color` are flags of `ant`, the Anthropic CLI, and both were added in version 2.16.0 on 2026-12-03. The release paired this command-line change with an API feature, the beta analytics list of projects in the new projects experience. That list was a beta feature at the time of the release.